**Q: I'm new to Claude Code and my project only has an AGENTS.md file. How can I tell whether it actually got picked up?**

Watch the terminal when you open the project. If the project has AGENTS.md but no CLAUDE.md, Claude Code shows this message before a normal turn:

```
no CLAUDE.md found; AGENTS.md loaded
```

The line tells you two things: Claude Code didn't find a CLAUDE.md, and it loaded your AGENTS.md as the project's instructions instead. This fallback requires Claude Code 2.1.277 or later, or 2.1.281 or later in some setups, such as on Amazon Bedrock or with telemetry off, and it can be changed under Project instructions in `/config`.